# Design note: will Full access fix a Grid-shared channel in Claude Tag?

**Proposal.** Claude Tag, the Claude app in Slack, refuses to respond in a channel shared across our Enterprise Grid because it can't check the channel for guests. The proposal is to change **How should Claude work in channels with guests** from **Restrict** to **Full access** for the scope covering the channel. Only an organization Owner can choose that value, and it applies to every guest channel the scope covers.

**What the change does.** **Full access** removes the guest check. That check posts the refusal in the channel, and it also refuses requests from another conversation, such as asking Claude to post there, with a message ending "shared across multiple workspaces and Claude can't verify whether it includes guests".

**What the change doesn't do.** The channel still won't act like a single-workspace channel.

- If its workspaces connect to different Claude organizations, Claude posts "This channel is shared among several Claude workspaces, so Claude cannot respond here." Claude declines in the same way when it can't confirm that the workspaces share one organization.
- If they all share our one Claude organization and **Respond in all channels** is on, Claude replies with only the organization's default access and settings.
- Claude can't write to a Grid-shared channel from a conversation outside it, even when every workspace belongs to one Claude organization.

**Alternative.** If the reply begins "This channel is shared with a workspace Claude hasn't been added to", the Claude app is missing from one of the Grid workspaces sharing the channel. A Slack org admin can add it to that workspace, and the membership check can run once every sharing workspace has the app.